The spend group of the BILL integration for Claude consists of `spend_list_budgets` and `spend_list_transactions`. Each of the two names uses the verb "list", one paired with budgets and the other with transactions. Spend is one of three areas the BILL listing in the Claude marketplace covers, the others being payables and receivables.